**Q: Once I've collected a whole class's answers, does the `k12-check-for-understanding` skill give me any help reading them as a group?**

It does. For each item, the teacher-facing notes that Claude writes under Anthropic's skill include two or three sentences on what to look for across responses. They address whether a shared pattern points to one prior-grade gap that several students can all be routed to, or whether the responses show scattered on-grade confusions (trouble with the current standard's own demand) that each need different handling. The skill also sets a test for the rows that pair responses with next steps: "If two rows route alike, the data isn't working."